**Q: After I delete a workspace from a telemetry destination's list, does the Claude API send anything back that I can log, or is the response empty?**

It sends a JSON body. A successful call to `DELETE /v1/organizations/telemetry_destinations/{destination_id}/workspaces/{workspace_id}` returns status 200 with a `DeletedTelemetryDestinationWorkspace` object, which confirms that the workspace came off the destination's list. The object has three fields:

- `type`, with the value `"telemetry_destination_workspace_deleted"`
- `telemetry_destination_id`, the destination's ID (`tdst_...`)
- `workspace_id`, the ID of the removed workspace (`wrkspc_...`)

With placeholder IDs, it looks like this:

```json
{
  "telemetry_destination_id": "telemetry_destination_id",
  "type": "telemetry_destination_workspace_deleted",
  "workspace_id": "workspace_id"
}
```

The response field is named `telemetry_destination_id`, whereas the path parameter is `destination_id`.